**Q: Attaching a memory store in the `docker-memory/` demo from anthropics/claude-quickstarts, I get a 400 back from `ant beta:sessions create --resource`: `resources are not supported with self-hosted environments`. I assume something in my local setup is wrong and I should recheck my files?**

A: No, rechecking local files won't help. The runbook for the self-hosted sandbox demos in anthropics/claude-quickstarts says this 400 means your organization doesn't have memory on self-hosted environments enabled yet, and that there is nothing to fix locally. The `docker-memory/` demo attaches the session's memory store by adding `--resource "{type: memory_store, ...}"` to the create command, and that request depends on the feature being enabled for the organization rather than on anything on your host.